A backfill loop for the Activity Feed of Anthropic's Compliance API pages through older activities using `has_more` and `last_id`. It begins at a stored cursor, or omits `after_id` to start from the beginning. It continues with `after_id=<last_id>` until `has_more` is `false`. The final `last_id` is persisted only after every page it covers has been stored. In pseudocode:

```text
cursor = stored_cursor
loop:
  if cursor is not null:
    page = GET /v1/compliance/activities?after_id={cursor}&limit=100
  else:
    page = GET /v1/compliance/activities?limit=100
  store(page.data)
  if page.last_id is not null:
    cursor = page.last_id
  if not page.has_more: break
persist(cursor)
```